Even the short seven-model list for Microsoft Foundry (hosted on Azure) includes Claude Sonnet 5.6 among the models that can be asked for leaner or more thorough responses through the Messages API. The one cloud platform where that Messages API listing is missing is Amazon Bedrock, not to be confused with Amazon Bedrock (bedrock-runtime). On Amazon Bedrock, Managed Agents is the only API that lists Claude Sonnet 5.6 for this control, the effort parameter.